Priya coordinates volunteers for a food bank, and each pickup is a to-do item in ClickUp. During a busy week she has to find existing pickups, add new ones, change details and leave notes for drivers, and she wonders whether she can do all of that by asking Claude.

The ClickUp plugin for Claude, found in the Claude marketplace, has a tool for each of these jobs. A tool here is a named operation that the plugin provides. For finding pickups there is searchTasks, and getTaskById retrieves a task by its ID. New pickups correspond to createTask, and changes to existing ones correspond to updateTask. Notes for drivers fall under addComment, the tool for adding comments. Priya reaches these abilities through natural language commands, for example "create a task for Thursday's bakery pickup."